**A startup request that a Claude Code gateway may reject**

As Claude Code starts, an Anthropic Messages format gateway can log an extra request that is neither inference nor token counting. Its job is to warm the connection, and turning it away is permitted. Clients set up with an HTTP proxy or a client certificate never send it, which explains why it appears for some developers and not others. The request is the `HEAD /api/hello` probe.